In a one-to-one DM, the Amplitude connection that applies is the one the member set up for themselves, not the organization-held Amplitude connector in Claude Tag. That same connection can also serve the member's own tasks inside a channel, with one condition: the member must allow it first. This connection is the member's personal Amplitude connector on claude.ai, and it stays separate from the connector that Claude holds for the organization.